# On-call guide: wait, change the key, or escalate

Many Claude Compliance API failures sort by the action that clears them.

## Wait and keep your IDs

- `Local sessions are not available.` (404) comes back on all calls for local sessions, those that run on users' machines, including the list. The endpoints are unavailable to your parent organization, perhaps temporarily, and the session ID plays no part.
- A 404 from the messages endpoint of a `pending` remote (cloud) session lasts until the session starts, because provisioning has produced no transcript yet.

## Change the key or the target

- **User data is refused.** Use a Compliance Access Key created in claude.ai with `read:compliance_user_data` selected. If the Activity Feed alone is what the request should read, send the Console Admin API key to `GET /v1/compliance/activities`; activity types such as `claude_chat_created` belong in `activity_types[]`.
- **The key has only the retired `read:compliance_org_settings` scope.** Scopes cannot be edited, so create a key with `read:compliance_org_data`, move the integration to it, and delete the old key last. A key that has `read:compliance_org_data` already is unaffected.
- **A delete in the new projects experience returns 403 with `organization_requires_own_api_key`.** Send a Compliance Access Key covering only the project's organization.
- **That delete returns 403 with no error code and a message beginning `Your API key can delete this kind of`.** The key's own organization does not hold the project; again use a key covering only the project's organization.

## Escalate

`organization_compliance_restricted` (403) means an organization the key reaches forbids this deletion through the Compliance API. The request deleted nothing, and it should not be retried. Contact your Anthropic representative if the content must be deleted.